An integration engineer builds his list of Zoom webinar permissions by taking each name and adding the same two suffixes. He wants to know whether any webinar calls break that habit.

Some do. The Zoom plugin in Anthropic's knowledge-work-plugins repository has a granular-scopes reference that maps Zoom API endpoints to granular OAuth scopes, their permission strings. Most webinar endpoints there have base, `:admin` and `:master` variants, but these three list only a base and an `:admin` scope, with no `:master` variant:

- List Q&As of a past webinar: `webinar:read:past_qa`, `webinar:read:past_qa:admin`
- List webinar participants: `webinar:read:list_past_participants`, `webinar:read:list_past_participants:admin`
- Delete a live webinar message: `webinar:delete:live_webinar_chat_message`, `webinar:delete:live_webinar_chat_message:admin`

Adding `:master` to these names would produce strings that the reference doesn't list, so he keeps only the two listed forms for each.